A test suite can show green simply because every test was skipped, and such a run says nothing about whether modernized code matches the legacy code. Zero executed cases means zero proof. To expose that situation, the Claude Code plugin code-modernization has Claude count what ran when it rewrites a legacy module in a new stack and state the number explicitly. The required wording, set in Step 3 of the `modernize-transform` command, is `equivalence cases executed: N`, with N replaced by the number of equivalence cases the run carried out.